While working around an invalid thinking block signature in the Claude API, a developer might set `thinking.block_binding.prefix_mismatch_behavior` to `"drop_block"` and forget the header that goes with it. The field is a beta feature, so without `thinking-binding-controls-2026-08-01` sent as a beta header, the request is rejected with status 400 and type `invalid_request_error`. Adding the header, turning thinking on, or removing the field resolves it. The error is recognizable by its final words, `block_binding: Extra inputs are not permitted`.